A chatbot-builder service sends every client's Claude API requests down a single path. One client qualifies for zero data retention (ZDR) and uses the service in two ways: an assistant for its own staff and a bot for its paying customers.

For the models that the service's Platform Zero Data Retention terms cover, traffic has to be split into two groups. On the Claude API, requests for eligible end customers (the service's clients) go through a workspace with ZDR. Requests for end customers who aren't eligible go through a separate workspace with 30-day retention.

The two-way client gets divided as well. When an eligible end customer serves Claude to their own customers, only their internal use can get ZDR. The developer therefore routes the staff assistant through the ZDR workspace and sends the customer-facing bot's requests through the workspace with 30-day retention.